413 Request Too Large, error type `request_too_large`, is returned by the Claude API when the request body exceeds the maximum size or when image data is too large. Retrying the same request does not help. Reduce the input size instead: truncate the conversation history, compress or resize the images, or split large documents into chunks.